**"Claude Code" entry in macOS Privacy & Security**

"Claude Code" became the name under which background agents appeared in macOS Privacy & Security as of Claude Code 2.1.153, released May 28, 2026. The same macOS change let those background agents keep their permission grants across upgrades, so permissions already granted to them remained in place after Claude Code was upgraded.